**Worked Example: One Email, Four Firm Types**

Suppose a firm sends one prospective client an email that offers advisory services and includes a backtest. The prospect did not ask for the backtest and is not a private fund investor. The SEC Compliance Checklist for Client-Facing Content, a July 2026 snapshot used by the compliance skill in Anthropic's Claude for Financial Advisors plugin, treats this email differently depending on the sender.

**An SEC-registered RIA (registered investment adviser)** is governed by Section 206 and by Rule 206(4)-1, the Marketing Rule, which binds advisers registered or required to be registered with the SEC. A backtest is hypothetical performance, and an offer of advisory services containing it is an advertisement even with one recipient. Neither exception applies, since the email does not answer an unsolicited request for that performance and is not a one-on-one with a private fund investor.

**A dual registrant**, meaning an RIA plus broker-dealer, reaches the same result and also faces FINRA 2210 and Reg BI.

**A state-registered adviser** is subject to Section 206, but its state's advertising rule governs. The Marketing Rule's checks serve as a proxy, and the chief compliance officer (CCO) should check the state's rule.

**A broker-dealer-only firm** falls under FINRA 2210 and Reg BI. Section 206 and the Marketing Rule's checks are not applicable to it.

Removing the backtest changes the analysis for the advisers. Most one-to-one communications without hypothetical performance are excluded from the definition of advertisement, as are extemporaneous live oral communications and information in regulatory filings. Section 206 antifraud duties apply to all of an adviser's client communications whether or not they are advertisements, and those duties are to make no untrue statements, make no misleading omissions and disclose conflicts.